A leaked API key that Claude uses from Slack calls for two separate actions. One is revoking the key at the service that issued it, since it keeps working there until you do. The other, which cuts off Claude's access in about a minute, is deleting the credential from its Claude Tag Bundle, an operation in the Claude Tag API beta for Claude Enterprise organizations.